**Choosing which `ssh` program Code runs**

By default, Claude Desktop on 3P starts SSH sessions in Code with whichever `ssh` comes first on the user's PATH. An administrator who wants one specific OpenSSH program can give its absolute path instead. That choice is strict: on a device that lacks the program, SSH sessions fail, because the app does not run a different `ssh` as a replacement. For that reason the setting belongs only on devices where the program is installed. The string key that holds this path is `sshClientPath` ("SSH client program"), supported since version 1.46388.1.